"Understand My Classroom, Build Tomorrow" is a Claude for Teachers workflow demonstrated by a high school teacher. He gives Claude a single folder that holds scores, attendance and grouping notes, all of it class data he already had. Claude works from that folder to build an understanding of his classroom, and that understanding is then used to plan differentiated lessons, in which each group of students receives its own work.